Quick decisions based on fresh data, including unstructured data, were something nearly every interviewed startup had a process for. At Heidi, Claude Code sorts customer and clinician feedback together with usage data to bring out product-insight signals, while Clay has its own internal analytics agent. Two companies, ClickHouse and Omni, put this kind of Claude-powered analysis inside the products they ship. Michael Segner's "The Claude Code guide for startups" (Anthropic, August 2026) names self-service data analytics among the most common processes that Claude sped up.